**Q: Of all the ways to stop photos from eating my context in a long Claude chat, which is the best default?**

Downscale each photo at ingestion, before it is first sent, so that keeping every image in the history is affordable. For Claude API models with preserved thinking, such as Claude Fable 5.2 and Opus 5.5+, this is the preferred option and the only one that loses nothing.

Preserved thinking is a check that ties each `thinking` block to the messages before it. Dropping or resizing a photo after it has gone out is an edit, which loses the reasoning after that point or fails the request. Resizing must therefore happen once, up front, and the resized image is replayed unchanged on every later request.